Updating the status of Zoom Contact Center users in a batch uses a write permission, not an update one: the Zoom plugin for Claude (anthropics/knowledge-work-plugins) pairs it with batch profile creation under the granular OAuth scope `contact_center:write:batch_users:admin`. Batch edits to the profiles themselves need `contact_center:update:batch_users:admin`, and removing profiles in a batch needs `contact_center:delete:batch_users:admin`. All three belong to the `batch_users` scopes.